The operations team at a bike-rental startup has a habit: every software upgrade comes with fresh credentials. An engineer is upgrading the link between Claude and the fleet inventory server, and the checklist tells him to swap the token as well.

For an MCP tunnel in Claude Enterprise, he should skip that item if the tunnel's page in **Organization settings > Tunnels** shows a **Beta token** and the install runs release 3.0.0 or later. Rotating the Beta token disconnects the tunnel clients that use it, so it should not be rotated for an upgrade.

A tunnel in this state was upgraded to 3.0.0 or later from an alpha release, and it follows the normal steps for upgrading to a new release. A Beta token can also mean a `3.0.0-alpha` chart, whose upgrade steps come from the Anthropic account team.